**Q: Quick sanity check on my spreadsheet: I entered our Claude API spend limit as a yearly budget and divided by twelve. Correct?**

No, drop the division. The spend limit is already a monthly figure: it is the maximum cost your organization can incur for Claude API usage in a month. It belongs to your usage tier, the level of limits on which your organization has been placed, so put the number in the monthly column unchanged.

Look up the value at `https://platform.claude.com/spending/spend-limits` in the Claude Console. It can change, because an organization can move to a higher tier over time or request higher limits. Keep it separate from rate limits, which cap requests per minute (RPM) and tokens per minute (TPM) rather than cost.